**Q: Valid values for `field` in a hookify condition?**

They depend on the rule's event. In the hookify plugin, a complex rule has a `conditions` list, and each condition's `field` names the piece of data to check. The writing-hookify-rules skill shows these:

- `bash` events (Bash tool commands): `command`
- `file` events (Edit, Write and MultiEdit tools): `file_path`, `new_text`, `old_text` or `content`
- `prompt` events (the user submits a prompt): `user_prompt`

A condition on the path of an edited file, for example, is written this way:

```yaml
event: file
conditions:
  - field: file_path
    operator: regex_match
    pattern: \.tsx?$
```